Two identifiers for what should be one workspace show up in a data analyst's export of Claude Tag settings, and joining on them returns nothing. One begins with a single letter and the other with a longer prefix.

They are different identifiers. In the `anthropic_beta_claude_tag_slack_workspaces` data source of the Anthropic Terraform provider (public beta), `items.sources.enabled.slack_workspace` is the workspace level among the settings levels that `enabled` can come from. It holds `slack_workspace_id`, a String with the workspace's identifier, which starts with `slws_`. Slack's own identifier is in `items.slack.workspace_id` and starts with `T`, such as `T0123ABCD`.

The item's `id` also starts with `slws_`, so that is the column of the same kind. One more name needs care: the data source's optional `slack_workspace_id` argument takes Slack's identifier, not the workspace's `id`.

```hcl
data "anthropic_beta_claude_tag_slack_workspaces" "one" {
  slack_workspace_id = "T0123ABCD"
}
```